**When would I put actual code in a custom skill instead of just writing instructions for Claude?**

Use code when the work is more reliable as a program than as written instructions. A skill's optional `scripts/` folder holds code that Claude runs while it follows the skill. Checking color contrast is a good example: a brand-guidelines skill can include a Python script, `scripts/check_contrast.py`, that takes a text color and a background color, computes their contrast ratio, and reports whether it is high enough. Its last lines look like this:

```python
ratio = (l1 + 0.05) / (l2 + 0.05)
print(f"{ratio:.2f}", "OK" if ratio >= 4.5 else "LOW")
```

Here `l1` and `l2` are the luminance values of the two colors, with the higher one first. `SKILL.md` tells Claude when to run the script.